**Q: I'm new to this API. When I update a Slack workspace for Claude Tag, do I put fields like `enabled` straight at the top of the JSON body?**

Nest them one level down. The request body of the Claude API's beta Update Slack Workspace endpoint (`POST /v1/organizations/claude_tag/slack_workspaces/{id}`) takes a parameter named `settings`, of type `BetaClaudeTagSettingsUpdate`, and that object holds the settings to change:

```json
{
  "settings": {
    "enabled": true,
    "instructions": "Keep replies short."
  }
}
```

Inside `settings`, include only what you want to alter. A setting you omit stays as it is, and a setting sent as null is cleared so that the workspace inherits it. If any value is refused, none of the settings in the request is stored.